**Ways to pay for Claude Pro, Max, or Ultra**

Hana writes grant proposals for a community theater and wants Claude Max. The theater pays most vendors by bank transfer, and she hopes to do the same here.

For Claude Pro, Max, and Ultra subscriptions purchased on the web, only credit or debit cards are accepted. A bank transfer will not work for a web purchase, so Hana needs a card, which she can later manage in Settings > Billing.

The rule differs for mobile purchases. When someone subscribes through Claude for iOS or Claude for Android, the Apple App Store or Google Play handles the payment and determines which payment options are available. Those subscribers manage the payment method and receipts in their app store account, which is where Hana would look if she chose that route.